**Q: Our Windows fleet runs Claude Desktop on third-party (3P). I plan to push `OTEL_LOG_ASSISTANT_RESPONSES` through a per-user registry policy. Good enough?**

No. That variable, which redacts model response text in the OpenTelemetry export when set to `0` (Claude Desktop 2.37337.1 or later), doesn't belong in a per-user Windows registry policy. Put it in the `env` block of the highest-priority Claude Code managed settings on the device.

Take care when you add it. New Claude Code managed settings can replace Claude Desktop's policy, including the sandbox, so don't deploy a fresh settings source on its own judgment call. Follow Anthropic's documented procedure, "Add a key to Claude Code managed settings", when you roll it out.